A product marketer suspects that a pricing page redesign caused a rise in trial starts, but her manager wants a method behind the claim.

The trend analysis process in the performance-report skill, from Anthropic's marketing plugin, runs in seven steps:

1. Chart the metric over time, with at least 8-12 data points for meaningful trends.
2. Identify the overall direction: upward, downward, flat or cyclical.
3. Calculate the rate of change, to see whether it is accelerating or decelerating.
4. Overlay key events, such as campaigns launched, product changes and market events.
5. Compare to benchmarks or targets.
6. Identify correlations with other metrics.
7. Form hypotheses about causation and plan tests to validate them.

Her redesign enters at step four as a key event. Under this process, the idea that it caused the rise is a hypothesis, and it comes with a planned test.